**What carries over between Daily brief runs**

Bookmarks, a ledger, notes and run records need a place outside the session, because every scheduled run begins as a new one. They live in `/mnt/memory/state/`, a memory store with read and write access, while the user's preferences come from `/mnt/memory/preferences/preferences.md` in a store the agent can only read. This arrangement belongs to the Daily brief quickstart on Claude Managed Agents, where cron in `deployment.md` launches each session, `agent.md` supplies the run steps, and spending is capped at $5 a run.